**How many credentials fit in one Claude Tag Bundle? We've added about 90 by script and just got refused.**

The cap is 100 per Bundle, and it counts every credential in the Bundle, including those that people added. With the Claude Tag API (beta, for Claude Enterprise organizations only), you can keep adding until the Bundle holds 100. The next add returns `400` with `credential_limit_exceeded`.

If that's the code you received, credentials added by colleagues probably make up the difference. To see everything, list the Bundle's credentials with `GET /v1/organizations/claude_tag/bundles/{bundle_id}/credentials`, which returns a paginated list, and count across all of its pages.